Catching up on a missed meeting, tracking client feedback, or finding a decision made in conversation are tasks Claude can handle from a user's work data. It can review Outlook Calendar meeting summaries, content, and attendee information, and it can narrow Outlook email by sender, date, subject, or other criteria to reach message content and metadata. Teams chats and channel discussions are available where the user participates. These abilities belong to the Microsoft 365 connector with a work or school account.